An organizer of a professional conference expects about 3,000 people at an online keynote and asks the developer building the event app which Zoom format can hold that crowd.

The Meeting SDK webinars reference in the Zoom plugin (part of Anthropic's knowledge-work-plugins GitHub repository) gives the comparison. It lists a maximum of 100-1000 participants for meetings and 500-50,000 for webinars. An audience of 3,000 is above the top of the meeting range, so the keynote calls for a webinar.

The choice also changes the roles the app has to handle. According to the same reference, a meeting has a host, co-hosts and participants, whereas a webinar has a host, panelists and attendees. The keynote speakers would be panelists and the audience would be attendees.